The SSE stream and the paginated events list split the job of reading a Claude Managed Agents (beta) session. The stream, which uses Server-Sent Events, supplies live events from the moment of connection onward and nothing earlier. The list supplies the session's full history, page by page.

```
GET /v1/sessions/{id}/events/stream   (live, from connection onward)
GET /v1/sessions/{id}/events          (paginated, full history)
```